A developer building a travel-planning assistant keeps the chat history in a list and posts the entire list to the Claude Messages API on every turn, along with the same system prompt and the same flight-search tools. By turn forty, almost everything in the request is a repeat.

Message threads, a beta feature of the Messages API, remove the repetition. A message thread is a conversation that the server holds for a short time. The assistant uploads the full conversation, the system prompt and the tools once. Each later request carries only the new messages and the `id` of the previous response, and the API rebuilds the whole conversation before it calls the model.

To use it, the developer adds the `thread` parameter and the `message-threads-2026-08-12` beta header. The local list stays, because it is needed to resend the conversation when a thread expires.